Changing one thing, testing and repeating is the remedy for making many changes at once, and reading the whole stack trace is the remedy for ignoring error messages. Confirming with logs or tests replaces unverified assumptions. Asking "why" until the root cause appears replaces fixing symptoms, and committing working states before risky changes replaces skipped git commits. These five pairings are the anti-patterns that the Debugging Guide for Autonomous Development tells its coding agent to avoid, in anthropics/riv2025-long-horizon-coding-agent-demo, the archived AWS re:Invent 2025 demo repository.